"Configuration" and "combination" are separate terms in the measured search, which weighs latency changes to a Claude API workload on an eval. A configuration is one pick of model, effort and thinking taken together, and the sweep over those three produces the configurations. A combination is a set of the other changes switched on at the same time. Combinations come later and are tried on the best configurations that the sweep found.